**How a Claude Code runner stops an overrunning hook's workers**

A tar, rsync or git process forked by a `post-session` hook normally ends together with the wrapper shell, because a Claude Code self-hosted runner signals the hook's entire process group: `SIGTERM` first, `SIGKILL` after two seconds. One case slips through. A worker that sent its own output to a file and survives the `SIGTERM` stage is beyond the runner, whose supervision ends when the hook's stdio closes. The limit that triggers this sequence is `--post-session-hook-timeout-sec`. It applies in self-hosted environments, which Team and Enterprise plans have in public beta.